**Deleting an Admin API key from Python: added, then removed**

An endpoint for deleting Admin API keys is absent from the Anthropic Python SDK as of version 2.24.0, which removed it on 2026-12-21. It had first appeared on 2026-12-14, next to support for reading, updating and listing those keys. The earlier release also let callers narrow the API key list by principal and by type, and it introduced the field `key_type`. That earlier release was version 2.21.0.